An IT director at a regional insurance firm has been asked to brief her executives on software that can carry out multistep work on its own, and she wants to hear from people who have built and scaled such systems. One resource that fits is a webinar that Anthropic and Box presented together, titled "AI agents in the Enterprise: Leadership lessons and demos from Box and Anthropic." It is described as a technical deep dive into AI agents with leaders from both companies.

The session suits her briefing because it combined two kinds of material: practical leadership lessons on how to build and scale sophisticated AI agents, and hands-on demos. She does not need to wait for a scheduled date, since the webinar is available on demand on claude.com at https://claude.com/resources/webinars/ai-agents-in-enterprise.